Every Friday, Marcus signs in to a supplier's portal and types dozens of order lines into a form by hand. The portal offers no API, so his attempts to automate it with a script went nowhere, mostly because of the login step.

The Claude Code Chrome integration addresses this kind of job. It lets Claude control his browser using the sessions he is already logged in to, so it can work in the portal under his existing sign-in. The integration has three intended uses: filling forms, automating sites that have no API, and testing web apps. Marcus's weekly chore matches the first two. When he later builds an internal order page of his own, the same Chrome integration can be used to test that web app in the browser.